**Set `traces: true` on my Claude apps gateway destination. Still no traces. What's missing?**

Each client also needs `CLAUDE_CODE_ENHANCED_TELEMETRY_BETA=1`. The Claude apps gateway pushes the general telemetry variables to Claude Code clients, but this one isn't among them, so enabling `traces` on a `telemetry.forward_to` destination isn't enough.

Set the variable in the `env` block of a managed policy:

```yaml
env:
  CLAUDE_CODE_ENHANCED_TELEMETRY_BETA: "1"
```

Developers approve it in the same security approval dialog that the pushed telemetry endpoint already triggers. Set it only in policies for the groups you want traced, and remember that traces can carry full Bash commands, tool inputs, and file paths from a developer's machine.